The `efs-2026-10-01` beta value is sent automatically on only some Admin API requests for customer-owned storage in Enterprise Frontier Safeguards (EFS, beta). The `ant` CLI and Anthropic SDKs, including Python, TypeScript and C#, send the credential and `anthropic-version` header for you. They add `anthropic-beta: efs-2026-10-01` on requests for an External Storage, which is Anthropic's record of a bucket. They do not add it on workspace requests that set `inference_data_privacy`, such as attach and detach. Pass it to the SDK yourself there, or add this option in the CLI:

```bash
--beta efs-2026-10-01
```